# Before and after: caching plugin data for an internal portal

An internal portal showed employees of a Claude Enterprise organization which plugins exist and how each is installed. It read the Plugins API, which only Claude Enterprise organizations can use.

**Before.** The portal fetched each plugin's version history to learn what members were running, and it refreshed a cached record only when `updated_at` moved.

**First problem: needless calls.** The list response already answers the question. On every plugin object, `components`, `reach`, `content_scan`, `display_name`, `description`, and `manifest_version` belong to the served version, identified by `served_version_id`. The newest version is `latest_version_id`. Both IDs carry the `pluginver_` prefix, and `reach` is one of `contained`, `privileged`, `remote`, or `null`.

**Second problem: stale installation badges.** The badge came from `organization_installation_preference`, the organization-wide value for an organization-owned plugin, with a marker from `organization_installation_preference_inherited` when the marketplace's default supplied it. Changing installation settings leaves `updated_at` alone, so the cache kept the old badge. Changes to shares, and changes to `content_scan` by itself, are equally invisible to the timestamp.

The timestamp does move when:

- the served version changes;
- the plugin becomes pinned, meaning `served_version_pinned` turns `true`, where it remains;
- a new version is stored, normally. A waiting version is the exception: it moves `updated_at` on becoming the served version, and not necessarily on being stored.

**After.** The portal overwrites every cached record from a full list:

```python
client = anthropic.Anthropic()

# Automatically fetches more pages as needed.
all_plugins = list(client.organization.plugins.list(limit=100))
```

This Python SDK call needs an Enterprise Admin API key with `read:plugins`. With no `owner_type` filter, it includes member-owned plugins, whose two installation fields are always `null`, so the portal shows no badge for them.